# Decision guide: tools, dependencies and model for a Claude Agent SDK workshop sub-agent

In Anthropic's Agent SDK workshop (`anthropics/agent-sdk-workshop`, Python), a sub-agent is a specialist that takes delegated work from the main agent, and it is defined by an `AgentDefinition`. Three questions settle how to equip one.

**What tools does it need?** The `tools` field lists what the sub-agent can use.

- A sub-agent that can do its job from its prompt alone gets `tools=[]`. The workshop's translator is this kind, since it only receives text and a target language.
- For a few specific tools, list their names, which take the form `mcp__category__tool`.
- For everything in a category, call the workshop's `_tools_for(...)` helper, which supplies whole categories at once.

**Does it need certain tool categories to be useful?** If it does, you may record them in `SUBAGENT_REQUIRES`, where the key is the sub-agent's name and the value is a list of category names. This step is optional. The benefit is that anyone who later enables the sub-agent without those categories sees a warning from the workshop runner. That warning is not fatal, so it works as a notice and does not enforce the dependency. A sub-agent with no dependencies is recorded with an empty list:

```python
SUBAGENT_REQUIRES: dict[str, list[str]] = {
    ...
    "translator": [],  # no tool deps — works from prompt alone
}
```

**How much reasoning does the job take?** The workshop's advice for the `model` field is to start from `"haiku"`, which it recommends for most sub-agents for its speed and low cost. Sonnet or opus is justified only when the sub-agent's task involves heavy reasoning.

For the translator, the answers come out as `tools=[]`, an empty dependency list and `model="haiku"`.